**Q: Why should I bother giving detailed answers in the product-legal setup interview?**

A: Every command in the plugin reads from the configuration that the interview writes. That is the reasoning given by the cold-start-interview skill in the product-legal plugin of Anthropic's claude-for-legal repository. A generic configuration produces generic output: a default risk calibration, a default review framework, a default escalation matrix, and a launch review that treats your company like every other company.

According to the skill, telling the plugin what counts as a P0 blocker versus an FYI at your company is the difference between "a product-legal AI tool" and "a tool that knows your house framework." More specific answers make the outputs more tailored to you.